The `MIGRATION.md` file holds the authoritative change list for upgrading the `anthropic` Python SDK from 0.x to 1.x. It lives in the SDK's own repository. Fetch it when you are able to while upgrading a project that calls the Claude API from Python. If another upgrade guide describes a 1.x change differently, follow `MIGRATION.md` and note the disagreement when reporting on the upgrade.